Free-plan users who visited claude.ai/code used to land on a "Disabled by org admin" page with nowhere to go next; they are now sent to the plans page, which offers a path to upgrade. Someone who queues a message in a cloud session can also retract it before Claude has read it. Pressing Esc or Up, or removing it from the queue, puts the text back in the message box. Both changes came to Claude Code on the web in release 2.1.269.